`auto_approve_read_only` is an example hook callback for the Python Claude Agent SDK. It exits with `{}` unless the event is `PreToolUse`, then checks `input_data["tool_name"]` against Read, Glob and Grep. A match returns an allow decision, which skips most permission prompts, and anything else returns `{}` for normal permission checks. The TypeScript counterpart casts the input to `PreToolUseHookInput` and tests `readOnlyTools.includes(preInput.tool_name)`.

```python
async def auto_approve_read_only(input_data, tool_use_id, context):
    if input_data["hook_event_name"] != "PreToolUse":
        return {}

    read_only_tools = ["Read", "Glob", "Grep"]
    if input_data["tool_name"] in read_only_tools:
        return {
            "hookSpecificOutput": {
                "hookEventName": input_data["hook_event_name"],
                "permissionDecision": "allow",
                "permissionDecisionReason": "Read-only tool auto-approved",
            }
        }
    return {}
```